**Q: Trying to set up a recurring cloud job with Claude Code and I get "Routines are off for your organization." A colleague sees "Scheduled tasks are off for your organization." Can I enable this in my settings file?**

Both messages mean the same thing, since claude.ai calls the feature either scheduled tasks or routines: cloud scheduled tasks are off for your organization, so you can neither create nor run them. Your settings file won't help, and neither will environment variables or CLI flags. Ask your Team or Enterprise Owner whether they can switch on the toggle labeled **Scheduled tasks**. It is under **Organization settings > Capabilities > Remote sessions**, at claude.ai/admin-settings/capabilities.